**Is there something in the Claude marketplace that lets me work with our customer records without leaving Claude?**

Yes. item is a listing in the Claude marketplace on claude.com whose stated purpose is to search, analyze, and act on CRM data, meaning the customer relationship management records a business keeps about the people and companies it deals with. The listing describes four things you can do with customer data directly from Claude: browse it, summarize it, update it, and analyze it. Because updating is on that list, item goes beyond read-only lookups and can change customer data as well as report on it.